**Q: Our real brand guide is a PDF attached to a Confluence page, not a page itself. My understanding is that the Brand Voice plugin's discovery tips still account for that. Correct?**

Yes. One of the Confluence tips in the discover-brand skill of Tribe AI's Brand Voice plugin is to search attachments for PDF brand guides uploaded to Confluence pages. Three other tips accompany it. Because Confluence spaces often have hierarchical page trees, the advice is to find the brand root page and explore its children. Recently updated pages are worth checking because brand guidelines evolve. A page with many watchers is treated as a sign of important shared content.